A data team's agent launches warehouse exports that take many minutes. Now and then an export is cancelled halfway, and the logs show a brief Claude API overload a few seconds earlier. The agent's Python loop uses async tools on the Messages API: it answers the export call immediately with a `tool_result` marked `status: "running"` and sends the outcome afterwards. A `finally` block at the end of the loop stops any job still in progress.

The cause is the Anthropic SDK's default of 2 retries. A short overload can use those up and end the loop within seconds, and the `finally` block then stops exports that were still running. An async tools loop should raise the client's retries. In the Python loop, set `max_retries=10` on the client in place of the default.